Bootstrap and authentication in the Zoom Meeting SDK's Electron wrapper belong to their own layer, the `zoom_sdk` wrappers. Four other layers are listed alongside it: a facade for the meeting service, a set of feature controllers, the settings service and its controllers, and a group of optional modules. That five-part breakdown comes from the Meeting SDK Electron architecture guide in the partner-built Zoom plugin, a Claude plugin for planning, building and debugging Zoom integrations.